So that a founder's attention can go to preparing for customer conversations, the logistics of arranging them can be delegated. The founder supplies a validated profile of target interviewees and requests a list of prospects, a drafted sequence of personalized outreach, and a tracking sheet. That sheet has columns for outreach status, follow-up cadence and interview completion. Claude Cowork takes the request and then runs the coordination, as laid out in the outreach exercise of Anthropic's Founder's Playbook.